After a Claude Cowork message sweep of unread Slack, Teams and Gmail messages, a user may look for the reply drafts inside each app and find one set missing. Those replies are in the chat with Claude instead. Saving drafts works for Slack and Gmail, and the exception is Microsoft Teams, where Claude has no ability to save a draft.